Some mornings a museum educator gets a summary from Claude, other mornings a list of activities, though he pastes in much the same request. His opening sentence mentions an exhibit and a school group but could be read several ways.

The prompting technique called "being clear and direct," taught in the Claude Academy course "Claude with Amazon Bedrock," fits this problem. It applies two principles, clarity and directness, to the first line of a prompt. The aim is simple language that leaves no ambiguity about what Claude should do.

Clarity covers the wording: plain terms and an exact statement of what is wanted. Directness covers the structure: an instruction with an action verb up front. Applying both, the educator opens with "Create a list of five activities for ten-year-olds visiting the fossil exhibit," which has only one reading.